**`MCP server "<name>" connection timed out after <N>ms` before v2.1.307**

Before v2.1.307, Claude Code showed a timeout message such as `MCP server "<name>" connection timed out after <N>ms` when an MCP (Model Context Protocol) server connection timed out while the computer slept or its clock jumped forward. That wording did not mention sleep or the clock. Later versions show `MCP server "<name>" connection timed out. Your computer went to sleep or its clock changed while connecting.` in this situation.